**Q: The member we signed out yesterday is back in Claude and has reconnected Claude Code. Will a second sign-out call fail as a duplicate?**

It won't. The Claude Enterprise Admin API sign-out (beta) can be repeated safely, and here a repeat does useful work: it ends every session, trusted device, or OAuth token that the person has picked up since your first call. If they had gained nothing, you would still get 200. With the Python SDK, run the same call again:

```python
client = anthropic.Anthropic()

user = client.beta.organization.users.sign_out("user_01AbCdEfGhIjKlMnOpQrSt")

print(f"id: {user.id}")
```

This sends `POST /v1/organizations/users/{user_id}/sign_out`. Signing out doesn't block new sign-ins, so the member can return after this call too.